**`tool_result` first: ordering inside a Claude API user message**

`tool_result` blocks must open the `content` array of the user message that returns them. This order produces a 400 error, since the text comes ahead of the result:

```json
[
  { "type": "text", "text": "Here are the results:" },
  { "type": "tool_result", "tool_use_id": "toolu_01" }
]
```

Text placed after every result is correct if the assistant turn called client tools only. If that turn also called a server tool whose result block is still missing, send `tool_result` blocks and nothing else.